Helping internal teams support customer deployments was the first job of a system that the customer experience company Cresta built with Claude Sonnet and Claude Opus. Whether it could become a customer-facing product, one that let customers build agents directly inside the platform, was then unresolved. That system was the early version of Conductor, the agent builder that Anthropic profiled on October 5, 2026.